**Q: Step one of three failed, so I aborted the other two. Claude doesn't need to hear about calls that never ran, right?**

It does. On the Claude API, each `tool_use` block (a tool request from Claude) gets a matching `tool_result` in the next user message, including the calls you chose not to run. For a skipped call, send its `tool_use_id`, set `is_error` to `true`, and explain briefly in `content`. If the failed step was `write_file`, the result for a later call looks like this:

```json
{
  "type": "tool_result",
  "tool_use_id": "toolu_02",
  "is_error": true,
  "content": "Not executed: the preceding write_file call failed."
}
```

All three results go in the same message. The computer use and browser use tools differ on wording, since each defines the exact text to return for skipped calls.